**Briefing: the Patrick J. McGovern Foundation's philosophy of AI**

The Patrick J. McGovern Foundation (PJMF) is a global philanthropy focused on AI and data for good. It built Grant Guardian, a tool powered by Claude for financial due diligence, which is the review of a nonprofit's finances before a grant is awarded. Anthropic's customer case study on the foundation describes the thinking behind this work.

**Core principle.** According to the case study, PJMF's approach centers on keeping humans in the loop. The foundation develops AI tools that augment human expertise rather than replace it. Grant Guardian reflects this choice, since it points grant makers to areas that need clarification and does not issue a verdict. Nick Cain, the foundation's Vice President of Strategy & Innovation, said, "We do not position or expect the tool to be used as the deciding factor."

**Who gains access.** The case study says this philosophy makes sophisticated analytical capabilities accessible to organizations of all sizes, not just those with large technical teams. PJMF itself is described as one of only a few private foundations with in-house engineers and data scientists, and it decided to build its tool for the whole philanthropic sector.

**Where it is headed.** Anthropic's account has PJMF positioning AI in two roles at once, as "an operational enabler and a programmatic lever." The future the foundation is working toward is one in which all philanthropic organizations, whatever their size or resources, can make more informed decisions and support innovative solutions to the world's most pressing challenges.